`"type": "custom"` marks an entry in an agent's `tools` array as a custom tool in Claude Managed Agents (beta `managed-agents-2026-04-01`). A custom tool is one that your own code runs when the agent calls it and the call is allowed. The entry is sent with `POST /v1/agents` and has a `name`, a `description` and an `input_schema` written in JSON Schema. This raw HTTP definition declares a linter tool with one required argument:

```json
{
  "type": "custom",
  "name": "run_linter",
  "description": "Run the project linter on a file",
  "input_schema": {
    "type": "object",
    "properties": {
      "file_path": { "type": "string", "description": "Path to lint" }
    },
    "required": ["file_path"]
  },
  "permission_policy": { "type": "auto" }
}
```